A help desk technician at a hospital supplier gets a ticket asking whether one department's Slack workspace is ready for Claude Tag. All she has is the identifier that Slack uses for it. The beta List Slack Workspaces endpoint of the Claude API can look up a single workspace that way when she passes `slack_workspace_id` to it:

```
GET /v1/organizations/claude_tag/slack_workspaces
```

If the workspace is set up, `data` in the response holds that workspace. If it is not set up, `data` is empty. One case behaves differently: a workspace that belongs to a Slack Enterprise Grid the organization has connected returns 404 until it is set up. Her lookup should therefore handle two forms of "not set up": an empty `data`, and a 404 for a workspace of a connected Enterprise Grid.